An Agent Skill's `description` and the remainder of its `SKILL.md` file have separate jobs. The description, of which each Skill has exactly one, drives selection: Claude uses it to pick the right Skill when potentially 100+ Skills are available. It must therefore hold enough detail for Claude to determine when this particular Skill should be selected. Everything else in `SKILL.md` supplies the implementation details, such as the instructions and code for carrying out the task.